**Repeat approval in Linked billing: definition and what decides the outcome (Claude Platform, beta)**

Repeat approval, or "approving again", happens when you send a customer to approve your app for a user profile that has a connection already. A connection is the link between the customer's Claude organization and that profile, created by the first approval in the Linked billing beta. Two things decide what the following code exchange does: the scopes that the current connection holds and the scopes in the new approval. Depending on that pair, the exchange issues a new access token, returns `invalid_grant`, or replaces the connection.